The `/brief` skill in the legal plugin of Anthropic's anthropics/knowledge-work-plugins repository gives Claude a list of what to look for in email when it prepares a daily brief with `/brief daily`, provided email is connected. The list has six items: new contract requests or review requests, compliance questions or reports, responses from counterparties on active negotiations, flagged or urgent items from the legal team inbox, external counsel communications, and regulatory or legal update newsletters.